Being approved by Anthropic may still leave a company unable to offer Enterprise Frontier Safeguards (EFS) for a promptable offering, since only some approved companies can do that. Approval is also not the only thing needed up front. The bucket and workspace steps on Claude Platform vary with whether the company or its customers hold the key and bucket, so that decision has to exist already. Approval and the chosen path are the setup's two prerequisites.